A developer at a trade association is adding a button that drops members into a monthly webinar from the member portal. He also hopes to tag each attendee with the association's own member code.

The portal uses Client View of the Zoom Meeting SDK for Web, so members enter through `ZoomMtg.join()`. Per the `zoom-meeting-sdk-web` skill in the Zoom plugin of Anthropic's knowledge-work-plugins repository, three parameters are required: `signature`, the JWT from the backend; `meetingNumber`, a string or a number; and `userName`. Two optional parameters matter here. `userEmail` is listed as optional but is required for webinars, so he must pass it. `customerKey` holds a custom identifier of at most 36 characters, which suits the member code if it fits that limit.

```javascript
ZoomMtg.join({
  signature: signature,
  meetingNumber: '1234567890',
  userName: 'User Name',
  userEmail: memberEmail,
  customerKey: memberCode,
});
```